**Kept roots in the srt Windows sandbox: writes separated, reads shared**

A kept root is an `allowWrite` directory whose write grant Anthropic Sandbox Runtime (srt) retains between sessions on Windows (alpha). Each one is tied to an identifier of its own, and only a session given that root carries the identifier in its token, so a session in one project cannot write another project's kept root. Reads get no such separation. Until the grant is removed, any sandboxed session can read a kept root, listed or not, including sessions started by other users of the same computer, because there is one sandbox account and group per machine.